**Did Claude Opus 4.8 get the new toolsets on Google Cloud?**

It did, on August 20, 2026, one day after the Claude API. Claude Opus 4.8 was on the list with Claude Opus 5, Claude Sonnet 5, Claude Fable 5, and Claude Mythos 5 on both platforms. No separate tool definitions were needed for Google Cloud, since the `tools` entries were identical. The toolsets in question were browser use (`browser_toolset_20260801`) and computer use (`computer_toolset_20260801`).